The august connector for Claude, used for interviews, focus groups and surveys with digital twins of a company's users, has five segment tools and two organization tools. For segments, it offers `create_segment`, `get_segment`, `get_segment_members`, `list_segments` and `archive_segment`. For organizations, the tools are `create_organization` and `list_organizations`. Segments are the groups to which a user can send surveys.